Advolve's plans, as co-founder João Sobreira described them in Anthropic's case study, had three parts. “We aim to transform the adtech industry by building a deep tech company through AI,” he said. The company was focused on exploring fine-tuning capabilities to combine Anthropic's models with its proprietary solutions. Sobreira also looked forward to hosting joint events with Anthropic in Brazil that would bring together influential companies.